# Design Review: A Chart UI for an MCP Server

**Plan under review.** A team wants its Model Context Protocol server to show an interactive chart next to a reporting tool's output. The plan has two parts. First, the chart is declared as a resource in advance, and each tool result includes a link to it. Second, the host injects a global object into the page, and the chart calls that object to reach the host.

The review compares this plan with MCP Apps as accepted in SEP-1865 (created 2025-11-21, Final status). That document is a historical record, and the current specification has the authoritative requirements.

**Comment on part one.** Declaring the chart ahead of time matches MCP Apps, but putting the link in the tool result does not. That variant is called resource links, and SEP-1865 deferred it because of gaps in performance optimization. In the accepted design, the chart is a predeclared resource with a `ui://` URI, and the tool references it through metadata. The host can then prefetch the chart template before the tool executes. The template also stays apart from the data in the tool results, which helps caching, and it can go through security review.

**Comment on part two.** A global API object was rejected in SEP-1865. It depends on injection that is specific to each host, and it does not work with external iframe sources. MCP Apps has the UI communicate with the host over MCP's JSON-RPC. If the team wants a friendlier calling style, the SEP leaves room for syntactic sugar on the server/UI side.

**Requested changes.** Move the reference to the chart from the tool result into the tool's metadata, and replace the injected object with JSON-RPC messages.